**Seeing how far a long job has come at a glance**

The lead on a car-wash booking backend checks in each morning and wants a quick count of what Claude has working, broken and untouched. So far she has been scrolling through test output by hand.

A structured `tests.json` file, which Claude keeps up to date across context windows, can hold per-test entries and totals together. Anthropic's example gives each test an `id`, a `name` and a `status`, then adds summary counts:

```json
{
  "tests": [
    { "id": 1, "name": "authentication_flow", "status": "passing" },
    { "id": 2, "name": "user_management", "status": "failing" },
    { "id": 3, "name": "api_endpoints", "status": "not_started" }
  ],
  "total": 200,
  "passing": 150,
  "failing": 25,
  "not_started": 25
}
```

Of 200 tests, 150 pass, 25 fail and 25 are not started. JSON makes the schema explicit to Claude, and a fresh session can review the file to see where the work stands.